PostHog is one of the 19 partner platforms that Anthropic names for Claude OpenTelemetry tracing, and its description is an all-in-one platform for building successful products. It accepts the OpenTelemetry Protocol (OTLP), so the Claude API and the Anthropic SDK can send it traces. Each trace is the full record of one request, built from spans for steps such as a model request or a tool use.